Nadia's CI job squeezes several subagent definitions into one long quoted string on the `claude` command line, and every edit turns into a fight with escape characters. She would like to keep them in a file in the repository.

Claude Code supports that for non-interactive runs. With `--print` (`-p`), the `--agents` flag accepts the path to a JSON file in place of the inline object:

```bash
claude -p --agents ./agents.json "<task>"
```

Two conditions apply. The file form needs `--print`, and an interactive session refuses a path. It also needs v2.1.281 or later, because earlier versions accepted only inline JSON and treated a file path as invalid JSON. A value read from a file is checked on every launch, including with `--resume` or `--continue`.